Farah's monitoring dashboard opens a notification channel to a Model Context Protocol (MCP) server, waits for a reply, and logs a timeout when none arrives. She suspects the server is broken. In MCP version 2026-07-28, having no reply at that point is expected. The stream opened by a `subscriptions/listen` request is long-lived, so the result, `SubscriptionsListenResult`, is sent only when the server tears the subscription down gracefully, for example during server shutdown.

Her client should therefore read the result as a sign that the subscription has ended. It also cannot count on seeing that result every time a stream ends: an abrupt transport close carries no response at all. Farah removes the wait for an immediate reply and handles two endings, one where the graceful result arrives and one where the transport closes without it.